`/legal-clinic:client-intake` and `/legal-clinic:client-letter` are two commands in the legal-clinic plugin for law school clinics, published in Anthropic's claude-for-legal GitHub repository. The first walks a student through intake on a new case, tailored to the practice area, with red-flag spotting and conflict checks. The second drafts a letter to a client in plain language at a 6th-grade reading level, for example an appointment confirmation or a status update. The student edits that draft and the supervising professor approves it.